# Code review: version checks in an Agent SDK init handler

**Submitted code** (TypeScript Agent SDK, where `message` is the `SDKSystemMessage` that describes the session at initialization):

```typescript
const canCancelQueued = message.claude_code_version >= "2.1.219";
const canMarkUnanswered = message.claude_code_version >= "2.1.312";
```

**Comment 1: detect the feature, not the version.** The init message has a `capabilities` array that names the protocol behaviors the Claude Code CLI implements. It exists so that an application doesn't need to compare `claude_code_version` strings. The array requires Claude Code v2.1.205 or later and is absent on earlier CLIs, so give it a default.

**Suggested change:**

```typescript
const caps = message.capabilities ?? [];
const hasReceipt = caps.includes("interrupt_receipt_v1");
const canCancelQueued = caps.includes("interrupt_cancel_queued_v1");
const canMarkUnanswered = caps.includes("ask_user_question_unanswered_v1");
```

**Comment 2: the stop button depends on two capabilities.** With `interrupt_receipt_v1`, `interrupt()` resolves with an `SDKControlInterruptResponse`, a receipt that lists the messages pending when the interrupt arrived. `interrupt_cancel_queued_v1` is a separate promise: the `interrupt` control request honors `cancel_queued: true`. Messages that the receipt would have put under `still_queued` are cancelled and appear under `cancelled`. That second capability requires Claude Code v2.1.219 or later. Test for each behavior you rely on, which is why the suggestion adds `hasReceipt`.

**Comment 3: gate the skip control.** `ask_user_question_unanswered_v1` tells you that the application can mark a skipped `AskUserQuestion` question with `unanswered`. Claude Code advertises it in v2.1.312 or later.

**Comment 4: don't validate the array against a fixed list.** `capabilities` is an open set. When a value is unfamiliar, ignore it and carry on.